**What's the curl command to read a compliance review case from the Claude API?**

*Before I write any real code I'd love to poke at this from my terminal. Can someone give me a command I can paste?*

Set `CASE_ID` to the case's ID (`rvc_...`) and `ANTHROPIC_API_KEY` to an Admin API key with the `read:compliance_review_cases` scope, then run:

```bash
curl https://api.anthropic.com/v1/compliance/review/cases/$CASE_ID \
    -H 'anthropic-version: 2026-10-21' \
    -H "Authorization: Bearer $ANTHROPIC_API_KEY"
```

This calls the Claude API's beta Get Review Case endpoint and passes the key as a bearer token in the `Authorization` header. A 200 response holds one compliance review case, the record of your organization's messages that Anthropic flagged and sent for review, with messages listed by ID and without their content.